Hannah administers the build and deployment systems at a logistics firm. One C# service there calls Claude, and she is tired of maintaining custom sign-in code for it: one path for automated workloads, another for developers at their desks, and a script that swaps between credential setups.

The service uses `Anthropic.Foundry`, the Foundry package of the Anthropic C# SDK, at version 0.5.0, which predates three authentication features. Version 0.6.0, released on 2026-05-05, added Workload Identity Federation, interactive OAuth and auth profiles to the client. All three arrived in that single release, so Hannah does not have to hunt across versions for them. Her concrete move is to have the team upgrade from 0.5.0 to 0.6.0, then compare each of the three features with the custom code that she hopes to retire.